During a live cooking class, the chef wants to hand the recipe PDF to the whole group, and later pass a modified version to one student who asked for it. The class runs in a web app built with the Zoom Video SDK for Web.

File sharing in this SDK goes through the chat client, obtained with `client.getChatClient()`. One method, `sendFile`, handles both cases, and its second argument, the receiver ID, decides who gets the file. The Zoom plugin's Video SDK reference uses receiverId 0 for everyone and a participant's `userId` for one person.

```javascript
const chatClient = client.getChatClient();

// Whole class (receiverId = 0)
await chatClient.sendFile(file, 0);

// One student
await chatClient.sendFile(file, userId);
```

The chef's "send to all" button passes `0`, and the per-student button passes that student's `userId`.